**Q: We're drafting a drug study. How does the clinical trial protocol skill break up the references, and roughly how many go in each group?**

Anthropic's clinical trial protocol skill (life-sciences GitHub repository) divides Section 11, References, into six categories, lettered A to F, each with a suggested count. FDA guidance documents get 5-10 entries, and similar clinical trials get 10-20. Device-specific references get 5-10, but only if the intervention is a device, so a drug study would leave that category out. Background literature accounts for 10-20 entries, intervention documentation for 2-5, and regulatory references for 5-10. Across all the categories that apply, Step 4 asks Claude for 30-60 references in total.